**How to Run Graded Work with Outcomes in Claude Managed Agents**

An outcome gives a Claude Managed Agents session a definition of done, turning a conversation into work that a grader checks. A session is one running agent instance.

1. **Write the rubric.** It is markdown with an explicit check for each criterion. Supply it inline, or upload it once through the Files API and reuse it across sessions:

```json
{"type":"text","content":"…"}
{"type":"file","file_id":"…"}
```

2. **Fill in the fields.** The `user.define_outcome` event has `description` for the task, `rubric`, which is required, and an optional `max_iterations` that defaults to 3 and cannot exceed 20.

3. **Send it.** After the session exists, send the event; the agent begins at once, without a separate `user.message`. To create and start in one call, include it as the single `user.define_outcome` in `initial_events`.

4. **Let the grader work.** It is provisioned automatically and has a separate context window, isolated from the agent's choices. Its pass/fail explanation goes back to the agent for the next iteration.

5. **Read the result.** Stream `span.outcome_evaluation_end`, or poll `GET /v1/sessions/:id` and look at `outcome_evaluations[].result`. The value `needs_revision` starts another cycle. The session goes idle after `satisfied`, after `failed` (the rubric is fundamentally mismatched) and after `max_iterations_reached`, which allows one last acknowledgment turn with no further evaluation. The fifth value is `interrupted`.

6. **Steer, stop or chain.** A `user.message` still steers the agent during an outcome, and `user.interrupt` marks the evaluation in progress `interrupted`. Only one outcome runs at a time; to chain a second, send a new `user.define_outcome` once the previous one has reached its terminal event.